**Drawing an architecture diagram for our Claude setup with a customer-managed encryption key. Is there any path where retained content leaves our key?**

There is one to draw. In rare cases Anthropic preserves specific content beyond the standard retention window, and for organizations using a customer-managed encryption key (CMEK) that content is re-encrypted outside the customer's key. The purpose is to let the investigation continue independent of your key, so your key no longer governs that item.

The path is narrow: all other retained content remains under your key. It is also logged. Access Transparency writes a `cmek_preserve` event to your Compliance API Activity Feed, and that event is your record that the key movement occurred.